**Q: How much stored user memory should a commerce agent load into each request, and where does it go?**

Anthropic's guide to the anatomy of effective commerce agents recommends three layers. A small fixed set is always in context: facts nearly every request depends on, like a shopper's default store and fulfillment preference, or an operator's store and role. A second layer is pre-fetched per turn from the same signals that pre-load a skill, so a shoe search pulls sizes and brand preferences. Everything else sits behind a lookup tool. For prompt caching, memory is per-user context, so all of it belongs in the session segment, the part that differs between sessions but stays stable within one. It goes below the cache breakpoint that ends the global segment shared by every session.